Readers of a dashboard that covers only part of a plant's nonconformance history should always see that coverage has a start date, along with that date or the reason it is absent. Claude for Manufacturing therefore keeps the "since" clause even when a run falls back and cannot read the oldest stored record. In that case the clause is printed as "since [date unknown: the register was not reachable this run]". The plugin's live-dashboard rules apply this to the banner of its Quality Register, where the date is never omitted.